**Claude Code Q&A: `/resume` and `/export`**

*How do I hop to a different conversation without leaving Claude Code? And is there a quick way to share one with a coworker?*

Each task has its own slash command, meaning a command typed at the prompt with a leading `/`. For switching, Claude Code 1.0.27 added `/resume`, which lets you switch conversations from within Claude Code. For sharing, version 1.0.44 introduced `/export`, which lets you quickly export a conversation so that you can pass it along. The two arrived in separate releases, with `/resume` coming first in 1.0.27 and `/export` following in 1.0.44.